Past chat search is available in Claude on paid plans: there, Claude can search the user's earlier chats. It comes in addition to memory, the feature in which Claude takes notes on what the user tells it and brings those notes into later chats. The two have different plan conditions, since memory is on by default on personal plans while searching past chats is a paid-plan capability.